December 14, 2026 is the date by which standalone Claude Design (claude.ai/design) closes, according to a notice that Anthropic put into Claude Code. The notice was added in release 2.1.302 of the coding tool. It was placed in two slash commands, one named `/design-sync` and the other named `/design-login`.